"Your own CA" is a certificate option for a Claude Enterprise MCP tunnel in which you create the certificate authority (CA) and its key goes into the deployment. Create a CA for that tunnel only, and keep your company CA out. The key is readable by anyone who can read the namespace's Secrets on Kubernetes, or the `data/` directory on Docker Compose.